A computer science student, Kwame, learns best from working code. For his capstone he is building a study-group video app and wants official starting projects to clone instead of a blank folder.

The Zoom plugin for Claude lists official Zoom Video SDK samples in its `build-zoom-video-sdk-app` skill, all under github.com/zoom:

- Web: `videosdk-web-sample`
- Web NPM: `videosdk-web`
- Auth: `videosdk-auth-endpoint-sample`
- UI Toolkit (web): `videosdk-zoom-ui-toolkit-web`
- UI Toolkit (React): `videosdk-zoom-ui-toolkit-react-sample`
- Next.js: `videosdk-nextjs-quickstart`
- Telehealth: `VideoSDK-Web-Telehealth`
- Linux: `videosdk-linux-raw-recording-sample`

The UI Toolkit is the low-code option of pre-built React components. Kwame could begin with the web sample at https://github.com/zoom/videosdk-web-sample, look at the auth sample for the authorization side, and switch to the Next.js quickstart if he picks that framework.